The limit on `budget_tokens` in a Claude API request depends on whether interleaved thinking (thinking between tool calls) is active. `budget_tokens` belongs to legacy manual extended thinking and sets a target for thinking tokens. Without interleaving, it must be less than `max_tokens`, which leaves room for the response. With interleaving, it may be higher than `max_tokens`, because every thinking block in one assistant turn draws on the same budget, and that turn is the whole tool-use loop. Claude 4.7 and later models return a 400 error for manual extended thinking.